**Q: Can Claude Code's telemetry tell me what each plugin actually adds, like hooks, MCP servers or skills?**

It can, through the `claude_code.plugin_loaded` OpenTelemetry event, logged per enabled plugin at session start. `has_hooks` says whether the plugin contributes hooks, either through hook configuration or as a mod. `has_mcp` says whether it contributes MCP servers. Three counters, `skill_path_count`, `command_path_count` and `agent_path_count`, give the number of skill, command and agent directories the plugin declares; they count directories, not individual skills, commands or agents. Also check `host_owned_mcp`. It is `true` when the SDK host manages that plugin's MCP connections and Claude Code skipped reading the plugin's MCP server configuration, and `false` otherwise.